**Q: Budget or forecast: which should I compare actuals to?**

It depends on the purpose, according to the variance-analysis skill in Anthropic's finance plugin. Actual vs Budget suits annual performance measurement, compensation decisions and board reporting. The budget is set at the beginning of the year and typically is not changed.

Actual vs Forecast suits operational management and identifying emerging issues. A forecast differs from a budget in that it is updated periodically, monthly or quarterly, to reflect current expectations. A board report would therefore call for the budget comparison, while a manager looking for problems as they develop would use the forecast comparison.